**More keys do not add Compliance API throughput**

Spreading traffic over several keys or endpoints does not raise capacity on the Claude Compliance API. Compliance Access Keys and the Admin API keys of linked organizations all draw from one pool held by the parent organization, whichever `/v1/compliance/*` path they call. That pool is the shared limit of 600 requests per minute. Where a Claude Console organization stands alone without a parent, it holds the 600-request budget itself and its Admin API keys share it. Higher limits are requested through your Anthropic representative.